A token exchange request in Workload Identity Federation, where a workload trades its identity provider's JWT for a Claude API access token, has to say which federation rule (`fdrl_...`) applies. Anthropic evaluates rules by ID and performs no implicit rule search. After receiving the request, Anthropic checks the JWT against the match criteria of the named rule. Acceptance requires that every matcher configured on that rule passes, so a rule with both `subject_prefix` and `audience` set needs both satisfied.